**I'm writing a Java app where Claude should search the web and also run code. What's the history of SDK support for those two, so I know how far back I can pin?**

In the Anthropic Java SDK, web search came first: version 1.4.0 (2025-05-07) added web search capabilities for the Claude API. Code execution arrived in two steps. The code execution tool was introduced in 2.0.0 (2025-05-22), and support for the `code-execution-2025-08-26` tool was added in 2.6.0 (2025-09-02). If your app needs both web search and `code-execution-2025-08-26`, the later of those releases sets the floor, so pin anthropic-sdk-java to 2.6.0 or newer.